**`client.Organization.ExternalKeys.Validate` in the Anthropic Go SDK**

`client.Organization.ExternalKeys.Validate` validates one of an organization's external keys. In the Anthropic Go SDK (anthropic-sdk-go) it takes two arguments, a context and the `externalKeyID` string, with no params value after them. The request is POST /v1/organizations/external_keys/{external_key_id}/validate. The method returns a pointer to `anthropic.OrganizationExternalKeyValidateResponse` and an `error`.

```go
// client is the SDK client, ctx is a context.Context,
// externalKeyID is a string
result, err := client.Organization.ExternalKeys.Validate(ctx, externalKeyID)
```